While adding customer attribution to a bedtime-story app, a C# developer rebuilds the request payload and considers dropping the model name and the streaming flag, since they seem to belong in the URL. The app uses an earlier Anthropic SDK on Amazon Bedrock (`bedrock-runtime`). With that version, the user profile ID, which attributes a request to an end customer, is added to the body by hand as `user_profile_id`.

Both fields have to stay. The SDK builds the URL from the body's `model` and, for streaming calls, from `stream: true`. The only change to make is adding `user_profile_id`, with the rest of the body left as it is. In C#, `MessageCreateParams.FromRawUnchecked()` replaces the whole body, as `body` does in TypeScript, so the developer copies in every original field, including `model` and `stream: true`.